**Why MCP tools can be absent on the first turn and present afterward**

An operator may notice that Claude lacks a server's tools when a session's first turn starts, yet has them later without any intervention. In Claude Code self-hosted environments, which run cloud sessions on your own runners and are in public beta for Team and Enterprise plans, this happens when an MCP server was still connecting and missed its wait. Sessions hold only briefly for slow servers, and they do so at two separate points: the session startup wait and the first-turn wait.